Hiding a finished dream from default listings is permanent, since Claude Managed Agents offers no operation to reverse it. The dream, a research-preview memory curation job, is not lost: anyone with its ID can still read it, and its `status` still shows `completed`, `failed` or `canceled` as before. What changes on the resource is that `archived_at` gets set. The operation is archive, it requires a terminal state, and repeating it has no further effect. In the Python SDK:

```python
client.beta.dreams.archive(dream.id)
dream = client.beta.dreams.retrieve(dream.id)  # still readable by ID
```